Crunched, an AI Excel analyst built on Claude, uses a forward-deployed model, meaning that it tailors the product to each firm's specific modeling and data integration needs. Co-founder Michael Sakowski explained the reasoning in Anthropic's case study: "Professionals aren't asking AI to create another DCF template—they already have those." In his view, they need help solving firm-specific pain points one at a time. DCF stands for discounted cash flow.